# Timeline: from the end of a Zoom meeting to a downloaded transcript

This timeline follows the recording pipeline in the Recording & Transcription guide of the Zoom plugin, a partner-built Claude plugin in Anthropic's knowledge-work-plugins repository.

**Before any meeting.** Three prerequisites must be in place: cloud recording is enabled on the Zoom account, the app has the `recording:read` scope, and a webhook endpoint exists for the `recording.completed` event. A webhook endpoint is the route in the app that receives event notifications.

**Step 1.** The meeting ends.

**Step 2.** The cloud recording processes.

**Step 3.** The `recording.completed` webhook fires. The guide assigns receiving these events to the `zoom-webhooks` skill. In its sample handler, the request body carries `event` and `payload`. When the event name matches, the handler takes `uuid` and `recording_files` from `payload.object`, loops over the files, and answers with status 200:

```javascript
app.post('/webhook', async (req, res) => {
  const { event, payload } = req.body;

  if (event === 'recording.completed') {
    const { uuid, recording_files } = payload.object;

    for (const file of recording_files) {
      // handle each file
    }
  }

  res.status(200).send();
});
```

**Step 4.** The app downloads the recording files through the API.

**Step 5.** The app gets the transcript through the API, if transcripts are enabled.

Steps 4 and 5 belong to the `zoom-rest-api` skill, which downloads recordings and transcripts. The guide labels both `zoom-webhooks` and `zoom-rest-api` as pipeline mode. Its third skill, `zoom-mcp`, serves agent mode, meaning AI-driven retrieval of transcripts and summaries, and it has a separate flow from these five steps.